Standard cost times quantity is "a price by another name," and a prior sell price times quantity is a price too. For that reason neither multiplication is allowed while a required labor or burden rate is missing. Standard cost can still be shown per unit as a material basis marked standard. Earlier sales can still be shown as history lines (order, date, quantity, price), but with no "unit price" heading and no suggestion that they guide the current job. Ballpark and typical-shop-rate requests are refused, no typical rate is named, and no ballpark is produced another way. Anthropic's Claude for Manufacturing plugin sets these limits in its quote-build skill.